If inference requests tagged with one user profile's ID start being refused while the rest of your end customers see no change, Anthropic may have restricted or banned that Claude Platform profile. Anthropic can turn away part or all of the requests carrying the ID during the time such a measure is open, and it doesn't spill over to anyone else you serve. A restriction or ban of this kind is called an enforcement action.